**Ignored `known_marketplaces.json` entry warning in Claude Code**

The `known_marketplaces.json` warning appears in `/plugin`, `claude plugin install` and `claude plugin update` when a plugin marketplace is already registered under another spelling of a reserved name. That entry stops loading. An example:

```text
known_marketplaces.json has an entry named "claude.code.plugins", another spelling of the reserved marketplace name "claude-code-plugins", so it is ignored. Remove it with: claude plugin marketplace remove claude.code.plugins
```

Run the removal command that the warning supplies, or delete the entry from `~/.claude/plugins/known_marketplaces.json`.